An engineer at a courier-training platform holds a Microsoft Foundry API key and a Kubernetes cluster installed some time ago. He goes to store the key for the self-hosted Claude Managed Agents server and finds no Secret called `cma-server-upstream`.

The variable he needs is `ANTHROPIC_FOUNDRY_API_KEY`, which a server with `inference.provider: foundry` reads from its environment. Where it goes depends on the install:

- **Docker Compose:** pass the variable to the server in the Compose stack. If that changes `.env` or `docker-compose.yml`, run `docker compose up -d` rather than restarting.
- **Kubernetes:** add it to the `cma-server-upstream` Secret.

His missing Secret has a likely explanation in the server values file. When that file contains `earlierNames: true`, the Secret goes by a different name, which is listed among the earlier object and command names.